**Q: I'm new to this. If Claude Code already writes the code, why did LG CNS need to build anything on top of it?**

Generated code is only part of what LG CNS's enterprise customers expect. They also want security, compliance, testing and uniform quality across thousands of APIs and screens.

To deliver that, the Build Center, LG CNS's 200-engineer technology delivery organization, built an engineering orchestration layer around Claude Code. This layer is called a harness, and it links the stages of a modernization project together: legacy analysis, business logic extraction, code generation, testing, verification and quality management. Code generation is one of those six stages. Anthropic's case study on LG CNS describes selecting the model as only half the equation.